**Can I add Object Lock or an archive rule to my EFS S3 bucket?**

*Our standard bucket template turns on S3 Object Lock and archives older objects. Fine to apply it here?*

No, either change breaks the bucket's checks. If you turn on S3 Object Lock, or add a lifecycle rule that expires or archives objects, a customer-owned Amazon S3 bucket for Enterprise Frontier Safeguards (EFS, in beta) fails **Test setup**. It also fails the check that Anthropic runs once a day on buckets that a workspace uses or that show as **Draining**.

The only supported way to change the bucket's lifecycle rules is to set `ReviewExpiryDays`. Exempt this bucket from the template and leave its other lifecycle settings as they are.